**One credential refresh for many terminals, and how to turn it off**

Three open terminals don't each start a Google Cloud credential refresh when Application Default Credentials expire simultaneously. Provided they use an identical refresh command and the same credentials, a single Claude Code process performs the refresh and the rest hold back. The wait has a limit: after 60 seconds with a request pending, a waiting process launches the command on its own. This behavior belongs to the `gcpAuthRefresh` setting, and the environment variable that switches it off, when given the value `1`, is `CLAUDE_CODE_DISABLE_AUTH_REFRESH_LOCK`.